Forty days remain on the credential that a podcast network's transcript-editing agents rely on, and the developer wants the shortest safe procedure for replacing it.

With self-hosted Claude Managed Agents on Kubernetes, the environment key that the Helm charts created is renewed with two commands. Run them at least once in the key's last 60 days, from the top directory of the installed release's archive:

```bash
helm upgrade cma-server kubernetes/server/chart --namespace cma-server -f cma-server-values.yaml --wait
kubectl -n cma rollout restart deployment/cma-dispatcher
```

The first command stores a new key in the Secret, provided the current key expires within 60 days, and forty days meets that condition. The second restarts the dispatcher, which polls the server for work and gives each session its sandbox pod, so that it reads the new key. This procedure renews only the charts' own key, not a key that the developer created separately.